**The line missing from a survey tool's savings estimate**

After moving large response tables out of the prompt, the developer of a market survey tool drafts a savings estimate for the finance lead. The tables now go through the Files API and are analyzed by Claude with code execution, so only results reach the context. The estimate lists the drop in input tokens and nothing else.

It needs one more line. On Claude Platform, the sandbox container where code execution runs is billed for its time, by the hour, once usage goes beyond a free allowance. That charge offsets part of the token savings.

A fair estimate uses cost per completed task: tokens for the request and the sandbox round-trip, plus any container time past the allowance. For survey tasks with nothing to extract or compute, the sandbox should be skipped, because the round-trip only adds tokens.